The developer of a crop-advisory app is combing through application code for a way to allow a month of storage, so that one workspace can call Claude Opus 5.6. The organization has a legacy zero data retention (Legacy ZDR) arrangement.

The control is in the Claude Console:

1. Open the Data retention page, `platform.claude.com/data-controls/retention`.
2. Choose the workspace in the dropdown menu at the top.
3. Select **Standard data retention**, the 30-day option. Some organizations, such as those approved for Enterprise Frontier Safeguards, see it named **Anthropic managed**.
4. Click **Save** and accept the terms in the confirmation dialog.

The setting covers the workspace's requests to every model. One warning applies to any organization whose Business Associate Agreement (BAA) covers protected health information (PHI) only under zero data retention: no PHI may be sent through a workspace with 30-day retention.